**Capitec before AI: growth, strain and a question of safety**

Capitec, whose work with Claude is described in an Anthropic customer case study, is one of South Africa's largest banks by client volume. It serves over 26 million clients, and just over half of them do nearly all of their banking in the Capitec app rather than at a branch. The app is kept running by around 150 engineers, part of a technology team of about 1,000, who rebuilt it on Amazon Web Services (AWS).

That rebuild answered a problem of scale. The bank's systems had been built to serve perhaps five or ten million clients comfortably, and they came to carry 26 million. Moving to AWS ended a run of month-end outages, but it did not free the engineers. "Seventy percent of our time was audits, support, uptime, what happened to this," said Andrew Baker, Capitec's Group CIO. "And then we would try and do a day a week worth of product development."

Capitec began 2026 convinced that AI could shift this balance from support toward building products, and it selected six experiments to learn how. One question had to be settled before any experiment could run: how can a bank let a model near production systems without risking a database-driven outage?

The bank's answer was to make its backbone safe for AI first and to build with AI afterward. "The biggest thing we didn't do is focus on asset creation," Baker said. "We focused on asset protection." The AWS rebuild had already separated systems that write data from systems that read it, and Capitec's own engineers built the bank's guardrails on that separation.